Editing the conversation history is blocked at one point in an Anthropic Python SDK tool runner loop: while your code is handling the compaction response, the summary message requested with `runner.compact_before_next_turn()` under the `compact-2026-09-04` beta. That response is about to take the place of the messages. Changing params other than the messages remains allowed. The two operations that raise in this situation are `append_messages()` and a `set_messages_params()` call that replaces `messages`.